A linked cloud account is a cloud account that an organization has proved it administers, so that the Anthropic programs it is approved for can apply where it uses Claude. Three kinds exist: an AWS account, a Google Cloud project, and an Azure subscription. The kind that you link determines the reach of the link, because each one covers its own specific set of Claude platforms inside that account, project, or subscription.